# Worked example: putting a figure into words

Anthropic's `k12-check-for-understanding` skill, in the anthropics/k12-teacher-skills repository, produces a student HTML file and a teacher HTML file for each math check. An inline `<svg>` read back as text says nothing about what it shows, so the skill has every figure carry its meaning in a `<title>` and a `<desc>`.

**A figure of grouped dots.** The text elements look like this:

```html
<svg viewBox="0 0 420 110" role="img" aria-labelledby="i1-t i1-d"
     xmlns="http://www.w3.org/2000/svg">
  <title id="i1-t">4 groups of 3 dots each</title>
  <desc id="i1-d">Four squares in a row. Each square contains 3 dots, for 12 dots in total.</desc>
</svg>
```

The title names the structure in the terms the item is read in, which is why it does not say "dice". The description adds what a student needs to work the item from text alone. Students read both, so both are written at the grade's level. Setting `role="img"` with `aria-labelledby` pointing at the two elements makes a screen reader announce them, and the same markup goes into both files.

**A figure of one coin.** Suppose the item asks what a pictured coin is worth. Claude first names the one thing the student must do, which is to identify the coin, and then writes text that leaves this job undone. Two drafts fail:

- "a dime" has already done the recognition.
- "one of the smaller coins in the jar" makes a comparison, and with a single coin drawn, no reader can see it.

The wording "a small silver coin with a ridged edge" passes, because the student still has to recognize the coin. If the answer depends on a property that only the figure carries, the item's stem names that property as well.